**I'd prefer that Claude look up tools with plain phrases instead of patterns. Is there an option for that, and would I have to change models?**

Yes, the BM25 variant of the tool search tool does that. With `tool_search_tool_bm25_20251119`, Claude finds tools in your catalog by writing natural language queries of up to 500 characters. Add it to the `tools` list of your Claude API request:

```json
{"type": "tool_search_tool_bm25_20251119", "name": "tool_search_tool_bm25"}
```

Model support matches the regex variant, `tool_search_tool_regex_20251119`: both are available on Claude 4.5 and later models. If your model already runs regex tool search, it can run BM25 as well.